The getting-started skill is one of two skills included in Google Analytics by Markifact, a plugin in the Claude marketplace. It teaches how to use the Markifact plugin to discover and run marketing operations, select connections and accounts, and work with files. Its description says to use it for onboarding or for guidance on the plugin's workflow.